To keep a local copy of a Managed Agents session file, PHP code lists the session's files, picks an ID, fetches the content and saves it with `file_put_contents`. The fetch step in the Claude PHP SDK is the beta method `$client->beta->files->download()`. The example saves the first file of session `sesn_abc123` as `output.txt`.

```php
$files = $client->beta->files->list(
    scopeID: 'sesn_abc123',
    betas: ['managed-agents-2026-04-01'],
);
$content = $client->beta->files->download($files->data[0]->id);
file_put_contents('output.txt', $content);
```